On a thread in Claude Managed Agents (beta), `workflow_run_id` shows whether a workflow run (one execution of an agent-written program) owns it. A run's thread holds the run's `wrun_…` ID in this field, and so does the `session.thread_created` event that announces the thread. Any other thread, along with its `session.thread_created` event, has the field set to `null`. The Python SDK represents that empty value as `None`. The Go SDK names the field `WorkflowRunID` and represents the empty value as `""`.